**A connector is listed in the Anthropic Directory, so Anthropic has audited its security and I can hook it up to Claude Code without worrying, right?**

That assumption is wrong. Anthropic reviews connectors against its listing criteria before adding them to the Anthropic Directory (https://claude.ai/directory), but it does not security-audit or manage any Model Context Protocol (MCP) server. A directory listing means the connector went through the listing review, and it should not be read as a security audit.

Anthropic's advice for Claude Code users is to write your own MCP servers or to use servers from providers you trust. Deciding whether a provider deserves that trust is up to you. You can also configure Claude Code permissions for MCP servers you connect.